**Minute-level usage on the Usage and Cost Analytics API: any limits?**

There are two. A request with `1m` buckets can span 24 hours at most, and any request that sets `time_bucket_width`, at any width, has to include `ending_at`. A valid per-minute query to the beta `/v1/organizations/analytics/usage` endpoint looks like this:

```
starting_at=2026-09-03T00:00:00Z&ending_at=2026-09-04T00:00:00Z&time_bucket_width=1m
```

Three days of per-minute data therefore takes three requests. If you're porting from the legacy Claude Enterprise `usage_report` or `cost_report`, expect both rules to be new. Those reports let you leave out `ending_at` when using `bucket_width`, and their `1m` buckets could cover up to 31 days.